**`CLAUDE_CODE_SYNC_PLUGIN_INSTALL=1` and `/reload-plugins` for uninstalled plugins**

`CLAUDE_CODE_SYNC_PLUGIN_INSTALL=1` loads a project-enabled Claude Code plugin without an install for one non-interactive `-p` run. `/reload-plugins` does the equivalent for the current session only. Both apply to a specific case: the plugin is listed by a relative path, such as `./plugins/formatter`, in the `marketplace.json` of a git marketplace that you have already added. Neither option is a lasting install, since one covers a single run and the other a single session.